# Decision Guide: Can Windsor.ai for Social Media Publish This Post?

Use these questions to check a planned post against Windsor.ai for Social Media, a connector listed in the Claude marketplace.

**Is the work organic content or a paid ad?** This connector links social sources only, a limit that its listing says keeps the tools on task. For paid ads, add Windsor.ai for Paid Media or the main Windsor.ai connector.

**Which format is the post?** The listing names these formats for four of the platforms:

- Instagram accepts image, Reel, carousel and story posts.
- Facebook Pages accepts text, link, photo, video and Reel posts.
- LinkedIn Pages accepts text, link and image posts.
- Threads accepts text and image posts, along with replies.

A Reel can therefore go to Instagram or a Facebook Page, a link post to a Facebook Page or a LinkedIn Page, and a carousel or story to Instagram.

**Does an image need uploading?** Image upload is listed as an action for both Facebook Pages and LinkedIn Pages.

**Should the post go out later?** Scheduling is listed for Facebook Pages, up to 29 days ahead. Scheduled posts there can also be listed or cancelled.

**Might the post need correcting or removing?** Facebook Pages posts can be edited or deleted, and published Instagram media can be deleted.

**Who will answer the responses?** The same connector can reply to Messenger messages for Facebook Pages, and it can reply to, hide, unhide or delete comments on Instagram.